**How far the engineer goes before the tunnel is archived**

Saving the logs is the engineer's first move when a Claude Enterprise MCP tunnel is compromised. Apart from the check of each tunnel, nothing after it happens for a tunnel that is still unarchived. Archiving is the first move of a second person, an Owner or Primary Owner, who also handles every step that names the Owner. The engineer who runs the stack takes the other steps and executes commands across all clusters and hosts. This pair launches the compromise response jointly.